**Decision guide: where does a lesson resource go?**

In the `k12-lesson-plan-creation` skill from the anthropics/k12-teacher-skills repository, the output contract decides what a lesson may use and where each item is recorded. These questions follow its rules.

**Is the item needed at all?** Lessons stay light on materials. The default kit is what every classroom has (board, projector, paper) together with the pages the lesson ships. A separate printable or manipulative earns a place only when the activity genuinely needs it, and the same thinking work done on the worksheet usually serves.

**Is it a printable or classroom equipment?** Cards, mats or a template that earn their place ship with the package, in whatever form serves them best. Equipment the classroom already owns is simply listed.

**Will students read it?** Then it is either printed in the package or named by its exact title.

**Will the teacher display it?** A video, photo or projected image lives in the lesson plan, named both in Materials and in the script of the phase that uses it. A student page carries only what is printed on it.

**Is it on the Materials list?** The match runs in both directions. Every listed item gets used somewhere in the lesson, and every item that students are sent to, in phases and extensions alike, shows up in Materials.

**Does a document point to it?** Each in-document reference must land on something that exists in the package. A table described as "below" is on that page, an exit ticket that is collected separately is printed as its own piece, and a reference table shares its numbers with the problems it supports. A task's prompt, inputs, supports and answer space remain on a single page.

**Is it an offer or a pointer to the chat conversation?** It stays out of the documents entirely.